Tomás runs a one-person consultancy and wrote his warning rules months ago. Looking at a list of names, he can no longer remember what each does or whether it is switched on, and he doesn't want to disable the wrong one.

The selection prompt in the hookify plugin's configure command gives both pieces of information. Each option's label follows the format `{rule-name} (currently {enabled|disabled})`, and its description is a brief summary taken from the rule's message or pattern. For example:

```json
{
  "label": "warn-dangerous-rm (currently enabled)",
  "description": "Warns about rm -rf commands"
}
```

From this, Tomás can see that `warn-dangerous-rm` is active and what it watches for. The state in the label also matters afterward, because Claude reads it to decide which way to toggle a selected rule.